A designer helping with a status dashboard compares a terminal screenshot against her color spec and finds the green is slightly off. The developer passed `0x2e7d32` in the Claude Code mod's code, yet the cells come out as `#337733`. No mistake was made. The dashboard uses `Raster`, the mod element that draws a grid of colored character cells in the terminal, and `Raster` rounds every color it is given to a smaller palette. The value `0x2e7d32` is one example: it is drawn as `#337733`. Exact hex values therefore aren't preserved in a `Raster` grid. For the dashboard, the practical step is to judge the colors by opening the pane and looking at what is actually drawn, and to pick status colors such as green, amber and red that are far apart.